The one-line answer instruction in Anthropic's 20-issue triage measurement on Claude Sonnet 5 constrains the final reply to three fields. DECISION and LABEL each come from a fixed list, REASON is a single clause under 15 words, and nothing may follow the line. Its wording was:

```
4. Finish with exactly one line in this form: DECISION | LABEL | REASON where DECISION is one of: triage-now, needs-info, close-duplicate; LABEL is one of: bug-confirmed, needs-more-info, duplicate-candidate, feature-request, upstream-issue, perf, ui-polish; REASON is one clause under 15 words. Output nothing after that line.
```